Who told whom to reroute the refrigerated truck? A freight-dispatch assistant needs to answer that for its operators, and the developer has been guessing sender and recipient from the wording of each message.

Multiagent sessions in Claude Managed Agents (beta) put this in the event payloads. Each agent works in a thread, its own isolated event stream, and two events cover messages between threads:

| Event | Meaning | Payload |
|---|---|---|
| `agent.thread_message_sent` | This thread sent a message to another | `to_session_thread_id`, `to_agent_name`, `content` |
| `agent.thread_message_received` | A message from another thread reached this one | `from_session_thread_id`, `from_agent_name`, `content` |

"This thread" is the one whose stream delivered the event, which is not always the coordinator. The payload names the other party, so the dispatch log pairs the `to_` or `from_` fields with the stream being read and displays `content` as the message.